Front-end developers at an online shop keep vendor dashboards and reference sites open next to their app inside Claude Desktop. Their manager is happy for people to browse there, but wants Claude to work only with the app being built and leave outside pages alone.

The managed setting `browserExternalPageTools` fits. An administrator on a Team or Enterprise plan sets it to `"disabled"`:

```json
{
  "browserExternalPageTools": "disabled"
}
```

Claude then can't use tools to read or act on external pages in the Browser pane, the pane that previews a running app and opens websites. Users can still visit external sites themselves, and local dev server previews in the Code tab are unaffected. The effect is broader in Cowork and chat, where Claude can't use its tools on pages in the built-in browser, localhost pages included.